The finance lead at a language-learning app asks a developer where the charges for a new AI tutor will show up. The company reviews its cloud spending in its Azure subscription and wants the tutor's cost to be handled in the same place.

Running the tutor on Claude in Microsoft Foundry gives them that arrangement. When a customer reaches Claude models through Foundry, the usage is paid for through the Azure Marketplace, and the billing unit is the Claude Consumption Unit. The company manages those costs through its Azure subscription. This billing applies to the deployment types in which Foundry resources offer Claude, namely Global Standard and US Data Zone Standard. The developer can therefore answer that the tutor's Claude usage will be billed in Claude Consumption Units via the Azure Marketplace.